Picture a PHP web app where each user click starts a Claude Managed Agents session. If the click handler also builds the agent, it repeats a provisioning step for an object that already persists. The correct split stores the agent's ID once and passes it to every later `$client->beta->sessions->create` call.

```php
// Setup script, run once
$agent = $client->beta->agents->create(
    name: 'Coding Assistant',
    model: 'claude-opus-5-6',
    system: 'You are a helpful coding assistant.',
);
$agentId = $agent->id; // store this
```

The call to keep out of the request path is `$client->beta->agents->create`.